**Q: I manage the project but don't build the software. Can I get through the preflight step of the Code Modernization plugin alone?**

Bring help. The README of this Claude Code plugin advises having an engineer who knows how the system is built and run for the first questions. The command is:

```
modernize-preflight <name> [target-stack] [--source <path>]
```

It checks whether the environment is ready by proving that a build works on the code and finding missing source. It also asks five questions that only a person can answer:

1. Is this the whole system or a slice?
2. Can it build and test here?
3. Is there custom build tooling?
4. Has anyone tried before?
5. Is anything off limits?